# True or false: the prebuilt toolset in Claude Managed Agents

**"Adding `{type: agent_toolset_20260401}` gives an agent file and shell tools only."**
False. The bare entry enables all eight members: `bash`, `read`, `write`, `edit`, `glob`, `grep`, `web_fetch` and `web_search`.

**"The environment's networking setting always keeps the web tools in check."**
False. The environment is the sandbox configuration, and `limited` is the only one of its `networking` choices that restricts the web tools. It holds them to the hosts in `allowed_hosts`. To have them off, name both in the toolset: `configs: [{name: web_fetch, enabled: false}, {name: web_search, enabled: false}]`.

**"A general assistant should get web tools in case it needs them."**
False. Breadth of purpose is not a reason. A web tool earns `enabled: true` in `configs` when the job names something that requires it: finding pages calls for `web_search`, and reading a URL calls for `web_fetch`.

**"Known sites may have to be listed in two places."**
True. They go in the enabled tool's `allowed_domains`. When networking is `limited`, they go in the environment's `allowed_hosts` as well.

**"`allowed_hosts` affects nothing but the web tools."**
False. Hosts added to it are also opened to the sandbox.

**"`permission_policy: {type: auto}` approves everything."**
False. Placed in the toolset's `default_config`, it hands the decision to the server, which has three possible responses. A call judged safe runs, a high-risk call is denied, and a call the server is unable to judge is paused.